**I only want Claude Code to reload env vars when `.envrc` or `.env` is modified. Do I write a regex for the matcher and escape the dots?**

No escaping is needed for the watch list. Use the `FileChanged` hook, which reacts to particular files instead of every directory change, and list the filenames in `matcher` with `|` between them. When Claude Code builds the list of files to watch, it splits that value into literal filenames and doesn't evaluate it as a regex. This watches both files in the working directory:

```json
{
  "hooks": {
    "FileChanged": [
      {
        "matcher": ".envrc|.env",
        "hooks": [
          { "type": "command", "command": "direnv export bash > \"$CLAUDE_ENV_FILE\"" }
        ]
      }
    ]
  }
}
```

`CLAUDE_ENV_FILE` is run as a script preamble before each Bash command.